# Troubleshooting Claude Code Cloud Sessions: Files, Modes, and Voice

These entries cover prompt-box and permission behavior that can surprise people who move from local sessions in Claude Desktop's Code tab to cloud sessions.

**Symptom: typing `@` lists no files.**
An @mention (`@` plus a filename) adds a file to the conversation context, but a cloud session can list files only after your first message is sent. Send that first message without the file, then @mention it in the next message.

**Symptom: Bypass permissions is missing.**
This is expected. Cloud sessions support three permission modes: Accept edits, Plan, and Auto. Bypass permissions, a mode intended only for sandboxed containers or VMs, isn't available in any cloud session, and that includes sessions running in a self-hosted environment.

**Symptom: Claude ran a shell command in Accept edits without asking.**
Accept edits (`acceptEdits`) reaches further in the cloud. Outside a cloud session, it auto-accepts file edits and common filesystem commands like `mkdir`, `touch`, and `mv`, and it asks before other terminal commands that aren't read-only. In most cloud sessions, the same mode lets Claude run most shell commands and make most file edits unprompted. To review the approach before work begins, start in Plan.

**Symptom: you aren't sure whether voice calls work at claude.ai/code.**
Look for the **Talk to Claude** button. If a cloud session at claude.ai/code shows it, clicking it starts a call just as it does in the desktop app. Voice calls are in public beta, and the plans covered are Pro, Max, Ultra, and Team.